Hours of manually navigating a codebase, and the chore of pasting code snippets into Claude.ai to supply context, are costs that Anthropic says its engineers have eliminated when joining a new team or touching code they do not know. They instead ask a tool to work out which files must change and how. That tool is Claude Code, which Anthropic's engineers reach for first on bug fixes, feature work and analysis alike.